**`.claude/commands/`: where custom slash commands are defined**

`.claude/commands/` is the directory that holds custom slash command definitions for the Claude Agent SDK. A custom slash command is a prompt template that users trigger with shorthand. Each one is a markdown file made of frontmatter with two fields, name and description, followed by the expanded prompt. The Claude Cookbook chief of staff example defines a command at this path, and users invoke it as `/slash-command-test`:

```text
.claude/commands/slash-command-test.md
```